**Giving a Claude plugin to someone in another organization or on a personal plan**

When the person who needs your Claude plugin belongs to a different organization or uses a personal plan, **Share** isn't the way to deliver it, since sharing covers only members of your organization. Send that person the plugin file instead, as a `.plugin` file or as a zip of the plugin. What they end up with is a separate plugin on their account, which they create by choosing **Add > Upload plugin** and adding the file.